**Ruby gem version for Claude API 2026-10-21?**

We have a Ruby app using the `anthropic` gem. A teammate says any recent update will put us on the new API version. True?

**Answer:** Not any update: you need the new major version. The Ruby `anthropic` gem first uses Claude API version `2026-10-21` at 2.0.0. Anthropic SDKs send the API version that was current when their major version was released, so updating within an earlier major version does not move you to `2026-10-21`. Upgrade the gem to 2.0.0, update your code for the API's breaking changes and for whatever the new gem version needs, test against `2026-10-21`, and release those changes together.